# Troubleshooting: CVP access isn't working in Claude Console

These entries are for organizations that are approved for Anthropic's Cyber Verification Program (CVP) and have assigned it to workspaces in Claude Console. CVP has three tiers: Defense Access, Red Team Access, and Specialized Access.

**Symptom: one workspace has no CVP access although its Access switch is on.**

Open the Programs page and select your tier's card. The page counts active workspaces, for example "1 of 2 workspaces active." A workspace remains inactive until it satisfies the requirements. Look along its row in the Workspaces table for any cell reading "Not set," "Not met," or "Allowed." Select each such cell and follow the fix. "Allowed" may sound harmless, but it is one of the three values that need attention.

**Symptom: the workspace uses API keys.**

Compare your keys with the rule for your tier:

- Defense Access, until February 28, 2027, allows only API keys that expire within seven days.
- Defense Access, after February 28, 2027, doesn't allow API keys.
- Red Team Access and Specialized Access need API keys turned off.

**Symptom: every workspace lost access at once.**

On Red Team Access or Specialized Access, check the seat count that the Console displays. Going over the tier's limit removes CVP access from all workspaces, not only the one where the extra person was added. Access stays off until the organization is back within the limit. When you count, include organization admins, because each of them takes a seat. A team that tallied only its workspace users can be over the limit without realizing it.